**Q: Am I right that Twinkle Hub isn't run by a government, and that I should go back to the agency's own document when something carries legal weight?**

You are right on both points. The Twinkle Hub listing in the Claude marketplace states: "This is an independent service, not an official government one." Twinkle Hub fetches, normalises and indexes official open data, but the service itself is independent.

On legal weight, the listing says: "For anything with legal effect, the originating agency's published document governs." A statute or court ruling found through Twinkle Hub can support research, while the document published by the agency that issued it is the one that governs.